**I want my agent run attached to a particular trace, not whichever span happens to be active when I call `query()`. Will the Agent SDK overwrite my value?**

It won't. Normally the Claude Agent SDK injects `TRACEPARENT` and `TRACESTATE` into the Claude Code CLI subprocess based on your application's active OpenTelemetry span. When you set `TRACEPARENT` explicitly in `options.env`, the SDK skips that automatic injection, which lets you pin the parent context you choose. In TypeScript:

```typescript
const options = {
  env: {
    ...process.env,
    // ... your exporter configuration ...
    TRACEPARENT: myTraceparent, // your own W3C trace context value
  },
};
```

Keep the `...process.env` spread, because `env` replaces the inherited environment in the TypeScript SDK. Tracing is in beta.